Version 1.39.0 of the Anthropic Ruby SDK, released on 2026-05-06, added Claude Managed Agents support for multiagents, outcomes, webhooks and vault validation. Roughly a month later, on 2026-06-09, version 1.48.0 extended the Ruby SDK's Managed Agents coverage with deployments and environment variable credentials.